Amara, a school administrator building a Claude Code plugin command for Asana, needs to know which pieces of information must be supplied before a task can be created.

Each MCP (Model Context Protocol) tool has a schema that defines its parameters, and `/mcp` in Claude Code displays it. The plugin-dev toolkit's tool-usage reference gives this example:

```json
{
  "name": "asana_create_task",
  "description": "Create a new Asana task",
  "inputSchema": {
    "type": "object",
    "properties": {
      "name": {
        "type": "string",
        "description": "Task title"
      },
      "notes": {
        "type": "string",
        "description": "Task description"
      },
      "workspace": {
        "type": "string",
        "description": "Workspace GID"
      }
    },
    "required": ["name", "workspace"]
  }
}
```

At the top level are the tool's `name`, its `description` and an `inputSchema` object. Inside that object, `properties` gives each parameter a `type` and a `description`, and the `required` array lists the mandatory ones. In this example, `name` and `workspace` are mandatory and `notes` is not listed as required.